The `request_counts` field of a retrieved Message Batch tallies the batch's requests by state. Among its counts are `processing`, `succeeded` and `errored`. In Claude's Message Batches API, which handles Messages API requests asynchronously, these numbers serve for tracking progress during a run and the outcome after it. The TypeScript SDK returns the field on the object from `client.messages.batches.retrieve`.

```typescript
const batch = await client.messages.batches.retrieve(messageBatch.id);

console.log(`Processing: ${batch.request_counts.processing}`);
console.log(`Succeeded: ${batch.request_counts.succeeded}`);
console.log(`Errored: ${batch.request_counts.errored}`);
```